**No Kubernetes here: how do I test a tunnel client under Compose?**

*We run our Claude Enterprise MCP tunnel with Docker Compose on one host, and the client won't connect. Everything I've seen so far uses `kubectl`.*

Docker Compose has its own form of the `doctor` diagnostic. Change to the install's deployment directory and run:

```bash
docker compose exec tunnel-client /tunnel-client doctor --config /etc/tunnel-client/config.yaml
```

Then fix the check that fails. That command is for a `tunnel-client` container that is up. If yours isn't running, get the error from its log:

```bash
docker compose logs tunnel-client
```

Take the message that it prints and find it among the tunnel client errors, one of the groups of MCP tunnel error messages.